# Exercise set: match the Claude administration task to its API

Background: a Claude Console organization is for building with the Claude API, and a Claude Enterprise organization is for using Claude apps such as claude.ai. Try each exercise before reading its answer.

**Exercise 1.** A new script will administer a Claude organization. What must happen before it calls any of the administration APIs?

*Answer:* It needs an admin credential, meaning an Admin API key or token. Getting the credential is step one. Step two is calling whichever API fits the job, such as the Admin API, the Usage and Cost Analytics API, the Analytics APIs or the Compliance API.

**Exercise 2.** A team in a Claude Console organization keeps separate workspaces for staging and production. It wants a program to manage those workspaces, the organization's members and the Developer API keys that call Claude.

*Answer:* The Admin API manages all three in a Claude Console organization.

**Exercise 3.** An engineering lead asks for a report on Claude Code use, and a budget owner asks for token usage and cost. Does one API cover both requests?

*Answer:* No. Claude Code use comes from the Analytics APIs, which report either that or how people use Claude in Claude Enterprise. The budget owner's numbers come from the Usage and Cost Analytics API.

**Exercise 4.** Which API reads activity records, and where does it read more than that?

*Answer:* The Compliance API reads activity records. In Claude Enterprise, chats and files are readable through it too. In a Claude Console organization, a Console Admin API key created after the Compliance API is turned on can read activity records through it.